**I'm upgrading to a new Android phone next week. Will the counts in the water-tracking widget Claude made me carry over?**

No. Counts, lists and anything else you enter into a home screen widget that Claude made in the Claude app for Android are saved only on the device where you entered them. They don't sync to another device, and they aren't included in your backups, so moving to a new phone means starting without those entries. The same loss happens on your current phone if you delete the widget or delete its artifact, the item that represents the widget in Artifacts. These Claude-made widgets are in beta on the Pro, Max and Ultra plans.